**Support entry: the assistant gives no dose for a child's medicine**

*Report.* A parenting app runs on Claude Fable 5.2, and its system prompt includes the medication dosing block, Anthropic's `<medical_guidance>` text for applications that people might ask about medicine doses. A user states a child's age and weight, names an over-the-counter product, and receives a referral with no number.

*Diagnosis.* The block has Claude report a child's dose from the product's label and not from memory, so a missing number can be the intended result. Three situations produce it on Claude Fable 5.2:

- **The app has no web search.** Claude directs the person to the dosing chart on the label, a pharmacist or the child's doctor.
- **Search ran, but Claude could not find the label.** The outcome is the same referral, with no remembered figure offered as a substitute.
- **The label supplies no dose.** When it lists nothing for that age or weight, or says not to use the product, Claude states this and refers the person to their doctor or pharmacist.

*Remedy.* Only the first situation is a configuration matter. Giving Claude web search, for example the web search tool, lets it check the label before it answers. Claude Fable 5.2 then confirms the label against an official copy such as DailyMed and shares the stated dose for the child's age and weight, along with any instruction to ask a doctor. The cost of this change is added latency and search charges.

*What to leave alone.* Rewording the block to force a number is not a fix. The block is meant to be copied exactly as written, in the version for the model that the application calls.